**Q: What should I expect to see nested under the server-side `anthropic.messages.create` span from the Claude API?**

Four kinds of OpenTelemetry child spans can appear under it:

1. `anthropic.model_request` spans.
2. Tool spans, one for each use of a server tool or an MCP connector tool that the API runs in the request.
3. MCP client spans, except those for tool calls, which aren't direct children of this span.
4. `anthropic.compaction` spans, one for each compaction.

This list applies to the API's span, the one with kind `SERVER`. The Anthropic SDK's span of the same name, with kind `CLIENT`, has the API span for that request as its child.